Kapture Browser Automation, a Claude marketplace plugin for controlling web browsers through the Model Context Protocol (MCP) using Chrome DevTools, provides 21 tools. In the order that its listing gives them, they are `list_tabs`, `tab_detail`, `navigate`, `back`, `forward`, `reload`, `show`, `click`, `hover`, `focus`, `blur`, `fill`, `select`, `keypress`, `screenshot`, `dom`, `elements`, `elementsFromPoint`, `console_logs`, `new_tab` and `close`.